**Long-running agent on Claude Opus 5.6, lots of history trimming on the API side. Which of those features can break kept thinking?**

Compaction at a token threshold and context editing never count as changes. The prefix check on models with preserved thinking compares what you sent, and those two features alter only what Claude reads.

Once a threshold compaction block exists, the comparison narrows to `system`, `tools`, and the messages from that block onward. If you use async tools, it also includes each tool call that was still running at that block, along with the call's last result before it.

On-demand compaction is different: it has its own conditions for kept thinking to stay valid, so don't assume that the threshold rules carry over.